**Malformed requests versus duplicates in Zoom API calls**

Two different mistakes produce two different client errors from the Zoom REST API, according to `common-errors.md` in the Zoom plugin (partner-built, hosted in Anthropic's knowledge-work-plugins repository). Sending an email that already exists, or repeating an operation, creates a resource conflict that is fixed by using unique identifiers; the status for it is `409 Conflict`. Leaving out a required field, sending invalid JSON or failing validation makes the request itself invalid, so the body format and required fields need checking; that case returns `400 Bad Request`.